A museum's IT team created its own certificate authority (CA) for connecting Claude to the collections database. Nobody remembers whether it was ever registered, and every request now fails.

The team's MCP tunnel in Claude Enterprise shows `tls handshake failed` in the proxy log for each request, a sign that Anthropic rejects the proxy's certificate. One possible cause is a CA that isn't active on the tunnel. To test it, the engineer prints the CA fingerprint and compares it with **Certificates** on the tunnel's page, which an Owner or Primary Owner opens from **Organization settings > Tunnels** in claude.ai.

The fix depends on the result. If the museum's own CA was never added, an Owner adds it to the tunnel. If the CA was revoked or has expired, the team replaces the tunnel's CA. Research preview tunnels need release 3.0.0 or later.